**Getting the right internal plugin in front of the right user**

An organization may want Claude Code to point people to a plugin at the moment their work calls for it, for example when they open a certain directory, when Claude reads a certain kind of file, or when Claude runs a certain command. Claude Code supports this for plugins in the organization's marketplace. You describe those conditions as signals, and a session that matches them can trigger an install suggestion, provided the marketplace is allowlisted in managed settings for terminal users. The signals live in the plugin's `marketplace.json` entry, inside a block named `relevance`.